Each credential type used in a `limited` cloud sandbox in Claude Managed Agents (beta) is subject to the Claude API restrictions there. Claude API access tokens fail in the same cases as API keys. Other Claude credentials from an organization other than the session's fail on every restricted call. A self-hosted worker running inside such a sandbox sends its tool results as session events, so its calls fail as session events do: 400 for the session's organization, and 400 or 403 for another organization, in stages from December 14, 2026.